**`numDimensions` and the query embedding**

`numDimensions` is the field in a MongoDB Atlas vector search index definition that sets the vector dimensions. In the March 2024 Claude Cookbook tutorial on RAG with Claude and MongoDB, the embedding generated for a user's query needs to have dimensions that match this setting. The tutorial embeds text with VoyageAI's `voyage-large-2` model and defines its index, named `vector_index`, as follows:

```json
{
  "fields": [{
    "numDimensions": 1536,
    "path": "embedding",
    "similarity": "cosine",
    "type": "vector"
  }]
}
```